Boris Cherny, creator of Claude Code at Anthropic, described how fast coding reshapes organizations while interviewing DoorDash co-founder and CTO Andy Fang for his Office Hours series. In Cherny's view, the speed of coding used to be the limiting factor on delivery. That limit dictated how teams were set up, why process and org reviews existed, and how often check-ins happened. Now that engineering is so fast, he said, companies are forced to rethink all of those arrangements.